# How to let Claude find and read a page when you have no URL

Users often name a document without linking it: "read the README from the anthropics/anthropic-sdk-python repository." On the Claude Messages API, you handle this by enabling two tools that Anthropic runs for you. Web search locates pages, and web fetch retrieves the full content of a webpage or PDF.

**Step 1: List both tools in one request.** This Python SDK example uses `claude-opus-5-6`:

```python
client = anthropic.Anthropic()

response = client.messages.create(
    model="claude-opus-5-6",
    max_tokens=4096,
    messages=[
        {
            "role": "user",
            "content": "Find recent articles about quantum computing and analyze the most relevant one in detail",
        }
    ],
    tools=[
        {"type": "web_search_20250305", "name": "web_search", "max_uses": 3},
        {
            "type": "web_fetch_20250910",
            "name": "web_fetch",
            "max_uses": 5,
            "citations": {"enabled": True},
        },
    ],
)
print(response)
```

**Step 2: Describe the target in plain words.** The user message can name a specific document or ask for a search and an analysis together. With both tools enabled and a named page that lacks a URL, `claude-opus-5-6` searches for the page first and then fetches the result. The handoff works because URLs from earlier web search results are, by default, an allowed source for web fetch.

**Step 3: Expect four stages.** For the quantum computing prompt, `claude-opus-5-6` does the following:

1. It runs web search to find relevant articles.
2. It picks the most promising results.
3. It calls web fetch to get their full content.
4. It writes a detailed analysis with citations.

Each tool carries its own `max_uses` value: 3 for search and 5 for fetch in this request. The `citations` setting sits on the `web_fetch` definition.